An internal platform team keeps a wiki of the AI capabilities that product squads can build on. A contributor adds a row for letting Claude open links, used first by a sports-news digest. Seeing that the capability qualifies for zero data retention, he ticks the HIPAA column as well, assuming that one implies the other.

That tick is wrong. The capability is Claude Platform's web fetch tool, which retrieves webpage and PDF content from specified URLs, and its two statuses are separate. It is eligible for zero data retention (ZDR), with restrictions applying to Covered Models. It is not HIPAA eligible.

The corrected row reads: web fetch tool, `/v1/messages` with the `web_fetch` tool; ZDR eligible with Covered Model restrictions; HIPAA not eligible. A ZDR footnote belongs there too, since `web_fetch_20260209` and later versions are not eligible for Legacy ZDR or EFS ZDR by default.